# How to Send a Screen Share with the Zoom Video SDK for Web

These steps follow the screen-share guide in the partner-built Zoom plugin, found in Anthropic's knowledge-work-plugins repository.

**Step 1: Get the stream and a preview element.** Call `client.getMediaStream()` to obtain the media stream, and provide a canvas or a video element where the share preview will be rendered.

```javascript
const stream = client.getMediaStream();
const shareCanvas = document.getElementById('share-canvas');
```

**Step 2: Confirm that sharing is permitted.** The plugin's example makes two checks before it starts. It treats a result of 0 from `getSharePrivilege()` as the host having disabled sharing, and a true result from `isShareLocked()` as the host having locked it. Either case throws an error.

```javascript
const privilege = stream.getSharePrivilege();
if (privilege === 0) {
  throw new Error('Sharing not allowed - host has disabled it');
}
if (stream.isShareLocked()) {
  throw new Error('Sharing is locked by host');
}
```

**Step 3: Start sharing.** The simplest call is `await stream.startShareScreen(shareCanvas)`. An options object can follow as the second argument. `displaySurface` takes `'monitor'`, `'window'` or `'browser'`. Setting `audio: true` shares system or tab audio, and `optimizedForSharedVideo: true` optimizes the share for video content.

```javascript
await stream.startShareScreen(shareCanvas, {
  displaySurface: 'monitor',
  audio: true,
  optimizedForSharedVideo: true,
});
```

**Step 4: Pause, resume or stop.** Each action has its own method on the stream. Use `pauseShareScreen` to pause the outgoing share, `resumeShareScreen` to continue it and `stopShareScreen` to end it.

```javascript
await stream.pauseShareScreen();
await stream.resumeShareScreen();
await stream.stopShareScreen();
```